**I used to teach second grade, so I'm curious. If Claude drafts the lessons at Super Teacher, what is left for the people to do?**

According to founder Tim Novikoff in Anthropic's case study, Super Teacher's content creators are former elementary school teachers, and Claude takes routine tasks off their hands. That frees them to enhance the AI-generated content with vibrant graphics, music, sound effects and age-appropriate humor, which he called "the type of work they love to do." Novikoff described a similar shift for the technical staff, saying, "Claude lets our engineers focus on high-level development." Engineers also review the code Claude generates before it is deployed.